**Much cheaper conversations, accuracy effect unresolved**

A clear cost result and an unclear quality result came out of the same test. Claude Sonnet 5 cost $0.062 USD per tau2-bench retail task instead of $0.223 USD, 72% less, across three runs on each side. Its pass rate slid from 79.2% to 76.0%, with each cheaper run at or below each costlier one, yet that gap of under 4 tasks lies within the spread of identical runs and can't be measured at this sample size. The only variable was prompt caching, with breakpoints on the system prompt and the latest message.